`version` on an agent update in Claude Managed Agents (beta) is a choice that depends on the caller. Interactive callers are advised to supply it by default, so the update applies only if the agent is still at the version last read. Leaving it out suits a declarative apply loop in which the loop owns the agent. A CI job that syncs checked-in agent definitions is an example of such a loop.